**The MCP Security IG and tool annotation design**

The Model Context Protocol (MCP) Security Interest Group does not own tool annotation design. The annotation model itself belongs to the Tool Annotations Interest Group, and the Security Interest Group's part is to provide security requirements as input. Trust and sensitivity annotations, which are the subject of the proposal SEP-1913, span both groups.